# Incident review: a workspace archived in the middle of a move

This example follows a team whose product uses Linked billing, the beta Claude API feature in which customers pay for Claude usage through their own Claude organization. Requests made with a customer's own OAuth access token run in the app's default workspace.

**What happened.** An engineer tidying the Claude Console archived the old default workspace before selecting its replacement. Archiving revokes the OAuth tokens that run in a workspace.

**Symptoms.** Refreshes failed with `invalid_grant`. For customers without a refresh token, access tokens stopped working within a few minutes.

**Containment.** The team halted refreshes for the affected customers at once. That step mattered: after a new default workspace is chosen, a refresh ends the customer's connection. Customers without a refresh token stay linked at that point.

**Recovery.** The team chose a new default workspace. It linked again each customer who had held a refresh token, and it had every other customer approve again.

**The order that avoids this.**

1. Confirm that the operator service account, which bills customers for the app, is a member of the new workspace.
2. On the **Client authentication** tab, click **Change workspace**, select the workspace, and click **Save**.
3. Give the change a few minutes to reach `auth.claude.com`. Tokens from a refresh in this window can still run in the earlier workspace.
4. Refresh the OAuth tokens of all customers who have a refresh token.
5. Have customers without a refresh token approve again with the same scope.
6. Archive the earlier workspace now, if it is no longer needed.